**How does Anthropic's Claude insurance chatbot example turn its product data into a model answer for a broad "what do you offer?" question?**

The product facts sit in a Python constant, `STATIC_CAR_INSURANCE`, which lists five standard coverages and three optional ones. The third sample conversation restates that material for a shopper: the five standard coverages become bullets, the optional ones go into a single sentence, and the reply ends by offering more detail.

```text
<example 3>
H: I'm shopping for car insurance. What does Acme offer?

A: Great choice! Acme's car insurance policies typically include:
- Liability coverage: Protects you if you're at fault in an accident
- Collision coverage: Pays for damage to your car in an accident
- Comprehensive coverage: Covers non-collision incidents like theft or vandalism
- Medical payments coverage: Pays for medical expenses after an accident
- Uninsured/underinsured motorist coverage: Protects you from drivers with insufficient insurance

We also offer optional coverages like rental car reimbursement, roadside assistance, and new car replacement.
Would you like more details on any of these coverages, or do you have specific questions about insuring your vehicle?
</example 3>
```

Several descriptions are reworded rather than copied, but the five coverage types match the static list.